A podcast producer records interviews over Zoom and asks a developer friend for an app that fetches the files afterward. The friend assumes that downloading needs a higher permission than viewing.

It does not, according to the scopes reference in the Zoom plugin, a partner-built Claude plugin in anthropics/knowledge-work-plugins. Among the OAuth scopes, the permissions that define what an app can access, `recording:read` covers both viewing and downloading recordings. `recording:write` is listed for deleting recordings, and `recording:master` gives full recording access.

For the producer's own files, `recording:read` is enough. The app would need `recording:write` if it were also meant to delete recordings. To work with the recordings of all users in the account, the admin versions are `recording:read:admin`, `recording:write:admin` and `recording:master:admin`.